**Two routes to a memory store, and only one is restricted**

An agent on Claude Managed Agents (beta) can touch a memory store in two ways. It can use a store that is mounted for it, or code in its sandbox can send requests about the store to the Claude API. In a cloud sandbox with `limited` networking, these routes are treated differently.

Mounted memory stores keep working. The memory store restrictions cover Claude API calls only, so an agent that relies on its mount needs no change on that account. Sandbox code that changes memory stores through API calls is what the restrictions reach.

Deleting a memory store shows how firm that limit is. Compare it with reading a session, for each owner of the API key. The *session's organization* is the Claude organization that runs the session; *another organization* is any other one, apart from trusted organizations in most cases.

| Key owner | Read a session | Delete a memory store |
| --- | --- | --- |
| Session's organization | Not affected | Fails |
| Another organization | Fails | Fails |

The first row corrects a natural guess. A key from the session's own organization is enough to read a session, yet it does not permit the deletion. The second row shows that an outside key loses both calls.

When a restricted call is rejected, its status is 400, 403, or 404. A developer who sees a 404 from sandbox code should therefore consider the restrictions as a possible cause alongside the usual ones. The remedy for an affected call such as the deletion is to move it out of the sandbox.